**List External Storage and Get External Storage (Claude API, beta)**

List External Storage and Get External Storage are the read operations for External Storage, meaning buckets registered from the organization's own cloud account. The Claude API beta reference gives their routes as:

```
GET /v1/organizations/external_storage
GET /v1/organizations/external_storage/{external_storage_id}
```

List External Storage returns the organization's External Storage, newest first. Get External Storage returns one External Storage in the organization.